**Programs that `egress-check.sh` requires**

The egress check script, `egress-check.sh`, tests the network rule on self-hosted Claude Code runners that use the self-hosted Agent Proxy (public beta). It depends on five programs: `curl`, `getent`, `openssl`, `ping`, and `timeout`. Before any network test, it looks for each one and stops with exit status 2 at the first that is missing:

```bash
for c in curl getent openssl ping timeout; do command -v "$c" >/dev/null || { echo "Install $c" >&2; exit 2; }; done
```

Some runner images, including the example runner image, lack `ping`. Add the `iputils-ping` package to those.